Managing a Claude organization from code is a two-step process. Step one is getting an admin credential, meaning an Admin API key or token. Step two is calling whichever API matches the task: the Admin API, the Usage and Cost Analytics API, the Analytics APIs or the Compliance API. Admin credentials exist for both kinds of organization, the Claude Console organization used for building with the Claude API and the Claude Enterprise organization used for Claude apps such as claude.ai.